**I keep seeing "Contentful Remote MCP App" mentioned next to the Claude plugin. What does that app actually do?**

According to the Contentful MCP listing in the Claude marketplace, the Contentful Remote MCP App makes Contentful spaces accessible to AI agents so that those agents can perform content management operations. The tools listed for the plugin give a sense of the range: `create_entry`, `archive_asset`, `create_content_type` and `create_locale` are among them. The app is also where access is governed. After installation, space admins get a dashboard for deciding which Contentful tools AI clients may use.